Priya runs IT for a logistics company. During a tidy-up of the company directory she changed a team's name from "Ops-Dispatch" to "Dispatch Operations", and she wants to know whether Claude will pick up the new name by itself.

Her company uses Claude Enterprise with SCIM provisioning, which makes the identity provider (IdP) the source of truth for user accounts. A group rename in the IdP has to be followed by a manual step in Claude: the renamed group must be re-synced. Priya opens Organization settings → Organization and access → User provisioning → SCIM directory sync and selects Sync.

The step protects the dispatchers' access. While the name held in the IdP differs from the one configured in Claude.ai, members of that group cannot get into the organization, and that lasts until the group mappings are updated.